**Reviewing a pull request for Claude Managed Agents: one agent has `effort: "xhigh"` and another has `effort: {type: "max"}`. One of those must be a bug, right?**

Both are valid. The `effort` field in a Claude Managed Agents (beta) `model` config object accepts two shapes: a level string, or an object of the form `{type: "<level>"}`. The levels are `low`, `medium`, `high`, `xhigh` and `max`, so the two levels in that pull request are real ones. Here is the same level written both ways in TypeScript:

```typescript
model: { id: "claude-opus-5-6", effort: "high" }
model: { id: "claude-opus-5-6", effort: { type: "high" } }
```

In either shape, `effort` sits next to `id` in the config object.